**Q: Switching observability vendors. Can I paste the new domain into my existing Claude OpenTelemetry destination and have its saved auth headers carry over?**

They don't carry over a host change. When you change the host of a destination's **OTLP endpoint URL**, you have to enter the header values again, so have the credentials ready before you start editing.

Check one more field. If the destination has a **Traces endpoint URL**, either give it the same new host or clear it. For example, moving from `gateway.example.com` to `otel.example.net` means that both URLs use `otel.example.net`, or that the traces URL is left empty.

To make the edit in the Claude Console, open the OpenTelemetry settings page with the **Workspace** filter on **All**, click the destination, update the fields and click **Save**.